**Can the server upgrade a customer silently?**

The team behind a library-cataloging tool hopes that an overnight job can hand individual credentials to its oldest member libraries without bothering anyone.

Each library has to take part. They pay for Claude usage through Linked billing, a beta feature of Claude Platform OAuth, and approved only the deprecated `org:billing_attribution` scope, which carries no customer token. A library gets its own tokens by approving the app again, through the same approval as its first link, with this scope string:

```text
billing:attribution offline_access
```

Leave the deprecated name out, or the pushed authorization request gets `invalid_scope`.

Two things must be ready before that approval. The app's **Permissions** tab in the Claude Console needs `billing:attribution` and **Offline access** turned on. The app also needs a default workspace, where requests with a customer's own access token run.